**Q: My nightly Managed Agents job runs while I'm asleep. Can I just have the loop approve anything that pauses so it finishes?**

Don't do that. With `"permission_policy": {"type": "auto"}` in Claude Managed Agents, a tool call can pause and wait for approval, and the loop in your application that reads the session's event stream is what answers it. Code should never reply `allow` to every paused call.

For an unattended run like your nightly job, the answer to a paused call should be `deny`. Write the event-stream loop with that branch in place whenever an agent uses the `auto` policy, whether it is set in the `default_config` of `agent_toolset_20260401` or on a custom tool.